A smart-home voice hub insists that each spoken command end in a function call: some routes demand one named function, others demand any function at all. Moving to Claude Opus 5.5 turns both kinds of route into 400 errors.

Those routes rely on `tool_choice`, the request setting that governs whether Claude must call a tool. Claude Opus 5.5 (`claude-opus-5-5`) launched on September 22, 2026 with the `tool_choice` types `any` and `tool` returning a 400 error. Falling back to Claude Fable 5.1 wouldn't help, because that model rejects the same two types.

The supported replacement is `tool_choice` type `auto` combined with strict tool use, the feature that guarantees schema-conformant tool inputs. The hub's developer changes both kinds of route to `auto` and turns on strict tool use, so a call such as setting a thermostat arrives with inputs matching the tool's schema.